**Q: A tool named in my `mcp_toolset` config was removed from the server. Will the API reject my requests until I clean it up?**

It won't. In the MCP connector (beta, Messages API), `configs` is the object of per-tool overrides inside the `mcp_toolset` entry that configures a remote Model Context Protocol server's tools. The API accepts a key in `configs` that matches no tool on the server, because a server's tools can change. This toolset remains valid even if `delete_all_events` no longer exists:

```json
{
  "type": "mcp_toolset",
  "mcp_server_name": "google-calendar-mcp",
  "configs": {
    "delete_all_events": {
      "enabled": false
    }
  }
}
```

A misspelled tool name is an unknown name too, so validation won't flag it. Server names are stricter: `mcp_server_name` must match a server defined in `mcp_servers`.